For its nightly accessibility audit, a municipal transit website zips its codebase and hands the archive to an agent. Since the code already lives on GitHub, Claude Managed Agents (beta) can mount the repository into the session directly. The repository is declared as a session resource, meaning an entry in the `resources` array given when the session is created. The entry has four keys: `type` set to `github_repository`, the repository's `url`, the `mount_path` where it is mounted, and an `authorization_token`, which is a GitHub token such as `ghp_...`. In the Anthropic PHP SDK it is a plain array:

```php
$resources = [
    [
        'type' => 'github_repository',
        'url' => 'https://github.com/org/repo',
        'mount_path' => '/workspace/repo',
        'authorization_token' => 'ghp_your_github_token',
    ],
];
```

Passing `resources: $resources` to `$client->beta->sessions->create` mounts the repository at `/workspace/repo`, which replaces the zip step.